Given a saved JSON payload from Claude Platform's Compliance API, three questions can be answered from its top level. Is it a Security posture result? Then `type` reads `security_posture`, with no other value possible. Whose security controls does it describe? The organization's UUID is in `organization_id`. Were the comments attached to attestations read for this response? That is reported by a string with values such as `not_enabled`, in the field `comments_status`.